A hotel group runs an incident response helper for its own IT staff on Microsoft Azure, calling Claude there. The developer wants an Anthropic program that the group is approved for to apply to that helper.

The fit is a linked cloud account: an Azure subscription that the group proves it administers. He enters the subscription's ID in Anthropic's Verification Portal, an admin runs a short setup in Azure, and the portal checks it. An Azure link covers a single platform, Claude in Microsoft Foundry, and the program works there only if that platform offers it.

The route changes if the group later sells the helper to other hotels. When a company's own customers use Claude through its product on Claude in Microsoft Foundry, the company shouldn't link the Azure subscription itself. Its Anthropic account team links the Foundry organization instead.